Before a release freeze, engineering manager Oleg wants to know whether Claude can change the firmware repository from the hardware team's Slack channel. He has started a spreadsheet of every bundle and direct grant to work it out. Claude Tag already shows the combined result on the channel's own page.

Oleg goes to **Claude's access > Channels** at claude.ai/admin-settings/claude-tag?access=channels and opens the hardware channel's page. Its **Claude's access** table marks a GitHub repository **Read-only** when nothing that applies to the channel gives Claude write access to it.

This view matters because a **Read-only** setting in one grant has no effect where another grant gives the repository at **Read and write** or covers it through **Every repository in**. If the firmware repository carries the mark, Claude in that channel can't push, open pull requests, or comment.